**The Compliance page in Claude Console gives me "page not found", and a colleague sees the page without any Compliance API section. Is something broken?**

For a Claude Console organization on the Claude API, both symptoms call for the same two checks. Confirm that you have the admin role, and confirm that your organization has no parent organization. If you are an admin and there is no parent, your organization might not be eligible for self-service enablement of the Compliance API. At that point, contact your account team or Anthropic support at `support.claude.com`. The page in question is the **Compliance** page at `platform.claude.com/data-controls/compliance`, where an admin of an eligible standalone organization turns on the **Compliance API** toggle.